The `fallbacks` field of server-side fallback, a Claude API beta that retries refused requests on another model, can't be used everywhere. Batch processing doesn't accept it. Token counting doesn't accept it either, so count tokens with each model's ID. It also conflicts with client-side fallback: when the two are combined, the SDK raises an error. Send such requests from a client with no middleware.